**Plan review: a proposal to use Claude Team API credits**

A colleague drafted a plan for the monthly Claude API credits included with their Claude Team subscription. The reviewer's comments follow each item.

> "First we add a card to Claude Platform."

That step isn't needed. Max, Ultra, and Team plans, discounted Team plans among them, deliver credits once a Claude Console organization is linked, and you can build applications and agents with no payment method on Claude Platform.

> "We link a test organization now and move to production later."

Reconsider this. The link is one plan to one organization, and only a request to support can change it. Link the organization you'll really build in.

> "Our lead's Max plan can feed the same organization."

It can't, because a Console organization receives credits from only one plan.

> "We add a Premium seat mid-month for a bigger credit right away."

The credit reflects seats at the start of the billing month. Three Standard and two Premium seats yield $260 USD, and an extra Premium seat makes it $360 USD starting the following month.

> "Leftover credits go toward Claude Code."

Claude Code is excluded, as are extra usage in the Claude apps and every cloud platform, even one used with the Console. Usage limits in Claude and Claude Code don't move either.

> "Auto-reload won't trigger while included credits remain."

It can. Included credits are spent first, but auto-reload responds only to the purchased balance reaching its threshold.